**Exercise set: decoding Claude Tag source objects**

In the Claude Tag API (beta, Claude Enterprise organizations only), every Slack channel and workspace object carries `sources` (`Sources` in C# and Go), which names the level behind each setting's value. A *stored read* shows what the object itself stores; an *applied read* (`include_inherited=true`) shows values after inheritance.

**1.** An applied read gives this source for `model`. What does it say?

```json
{"type": "slack_workspace", "slack_workspace_id": "slws_011CZkZnWa7xPc3uJfZe5LgT"}
```

*Answer:* The model comes from that workspace or from settings stored on its Grid. The ID field is never `null`.

**2.** A channel's source for `environment_id` is `null` in one read and `{"type": "default"}` in another. Which read is which?

*Answer:* `null` belongs to the stored read, where the channel sets nothing. `{"type": "default"}` belongs to the applied read, where no level sets it. A set value would point to the channel itself in the stored read and to the setting level in the applied one.

**3.** Do `slack_default` and `default` mean the same thing?

*Answer:* No. The first is the organization's Slack defaults and the second is the built-in default. Neither has an ID field.

**4.** Which types use `slack_channel_id`?

*Answer:* `slack_channel` and `slack_parent_channel`, the parent of a code channel.

**5.** For which setting can `slack_grid_channel` appear?

*Answer:* Only `enabled`. When neither the channel nor its own workspace sets it, a `true` stored for the same channel under another Enterprise Grid workspace overrides the Slack defaults. The ID field is `slack`, holding Slack's own `workspace_id` and `channel_id`. In channels shared across workspaces, Claude might still follow the Slack defaults alone, which no response shows.